A freelance developer named Tunde has a recipe assistant working for single questions. His client now wants cooks to be able to keep chatting: ask for a soup recipe, then ask how to double it, then ask for a substitute ingredient. Tunde goes looking for a setting that makes the service remember the thread.

With Claude on Amazon Bedrock, remembering is the job of Tunde's code, because Bedrock and Claude store no messages and treat every API call as independent. A multi-turn conversation, meaning several back-and-forth exchanges that keep their context, takes two steps:

1. Manually maintain a list of all messages in the application code.
2. Provide that entire list with each follow-up request.

When a cook asks about doubling the soup, Tunde's request therefore carries the original question, Claude's recipe and the new question together.